**The `01_The_chief_of_staff_agent.ipynb` notebook**

`01_The_chief_of_staff_agent.ipynb` is the Claude Cookbook notebook that follows "The one-liner research agent" and moves from single agents to multi-agent orchestration with the Claude Agent SDK. It teaches three things: orchestrating specialized subagents under a coordinating agent, implementing governance through hooks and custom commands, and adapting output styles for different stakeholders, such as executives versus technical teams.